An API gateway sits between a car-wash chain's admin panel and Claude Platform, and it forwards only routes that are listed explicitly. The panel must show the change history of the agent's notes, scrub an old snapshot on demand and reach a single note, so the developer needs exact methods and paths.

For Claude Managed Agents memory stores (public beta), these are the three routes:

```
GET    /v1/memory_stores/{memory_store_id}/memory_versions
POST   /v1/memory_stores/{memory_store_id}/memory_versions/{version_id}/redact
POST   /v1/memory_stores/{memory_store_id}/memories/{memory_id}
```

The first lists memory versions, the immutable `memver_...` snapshots created on each mutation. The second redacts one version, clearing its content while keeping the actor and timestamps. The third addresses an individual memory by its `mem_...` ID. Version paths hang directly off the store, not off a memory.

These requests use the `agent-memory-2026-07-22` beta header. The gateway must not add `managed-agents-2026-04-01`, because both together return a 400.